**api-crm.itinovo.com and the itinovo CRM plugin**

The address api-crm.itinovo.com appears in the Claude marketplace listing for a plugin that lets travel agencies, tour operators and DMCs work on their itinovo CRM by talking to Claude. It is the host reached by the connector that ships with that plugin. The plugin is named itinovo CRM, and the connector listed among its contents is named Itinovo Crm.